**Q: I was browsing anthropics/k12-teacher-skills on GitHub and saw an `evals` folder. What's in there, and who wrote it?**

The `evals` directory holds evaluation rubrics, which are lists of scoreable criteria for benchmarking the quality of K-12 classroom materials. They cover materials generated by the skills published in the anthropics/k12-teacher-skills repository, and they are also meant for similar artifacts. Learning Commons and Anthropic developed the rubrics jointly. The two organizations describe the work as part of a shared commitment to transparent, field-grounded quality standards for AI in K-12 education. The repository as a whole contains the source code and evaluation framework for the agent skills included with Claude for Teachers, and the `evals` directory is where the rubrics live.